**For the Claude Platform OAuth client assertion I set `aud` to `https://auth.claude.com/v1/oauth/token`, since that's the endpoint I'm calling. Right?**

That's the wrong value. In Claude Platform OAuth (beta), the `aud` claim of the client assertion, the JWT your identity provider issues to authenticate your app, is neither the full URL of the endpoint nor your client ID. It is your app's configured audience. Open the app's **Client authentication** tab and copy the **Expected audience**. If that setting reads `https://auth.claude.com`, the claim is:

```json
{
  "aud": "https://auth.claude.com"
}
```

Use your own app's value, and supply exactly one audience. A JWT listing several doesn't meet the requirement.